# Design note: alerting on WSL policy failures from Claude Desktop

**Goal.** Our telemetry collector should tell us when Claude Code managed settings replace our Claude Desktop policy in a Code session that runs in WSL (Windows Subsystem for Linux).

**Event to match.** WSL has no event name of its own. When Claude Code in WSL reports that it doesn't apply the policy values and a limit from the policy is missing, the collector receives `desktop_ssh_policy_check_failed`, the event also tied to the remote-host check, and its `backend_kind` attribute is `wsl`. The rule needs both parts:

```text
event:        desktop_ssh_policy_check_failed
backend_kind: wsl
```

A rule that watches only `desktop_local_policy_check_failed` is aimed at a different check, the one for sessions on the device itself, so it is the wrong match for WSL.

**When the underlying check runs.** With Claude Desktop 18.19841.0 or later, every start of Claude Code in WSL triggers the question about policy values. From Claude Desktop 19.56994.0, a "no" from Claude Code makes Claude Desktop repeat the question once each turn finishes. Devices on versions before 18.19841.0 fall outside this check, so silence from them says nothing about their WSL sessions.

**Matching alerts to help-desk reports.** The user-facing side borrows from SSH as well. The message in the session is the one shown for policy status on a remote host, with `wsl:<distribution>` substituted for the host. Support staff who get a report of a remote-host policy message should look for the `wsl:` prefix, treat the case as a WSL one, and note the distribution name that follows it.